**No gain on tags, no luck on opening hours**

The developer of a public library's website assistant enabled up-front reasoning on `claude-haiku-5-5` through the Claude API, hoping for two wins. Genre tags for new books would sharpen, and the assistant would stop missing the branch's holiday hours. Neither changed much.

Both results match how thinking works. Thinking is the work Claude does before it answers, and it pays off most when an answer depends on steps, as in math, coding, analysis, and agent work. A short label such as a genre tag, or a plain lookup, gains little, and Claude thinks little about those. The holiday hours are a different limit: thinking adds no facts that Claude lacks. The schedule has to reach Claude in the request, because no amount of reasoning will produce it.